**New key or old key: when the label goes on**

Timing differs by the key's age. An existing Google Cloud KMS key may serve Claude's customer-managed encryption keys (CMEK), but it needs the organization label first. A new key receives the label as it is created. In the Google Cloud console, open **Additional settings** on the key form, click **Add label**, and enter `anthropic-org-<ORGANIZATION_UUID>` with the value `true`. From a terminal, `gcloud kms keys create` takes this flag:

```bash
--labels=anthropic-org-<ORGANIZATION_UUID>=true
```